`/ship` in Claude Code can normally commit your work before it opens a pull request, but public repositories are an exception: the command doesn't commit there. Before running `/ship` in a public repository, make the commit yourself, and make it on a branch other than the default branch.